A launch coordinator at a hardware company has back-to-back meetings all afternoon and cannot watch a long task run. She also finds that every release differs just enough that her routine work never became repeatable. Claude Managed Agents sessions run in the cloud, and Jess Yan, the product's manager, says this lets her walk away and come back to find the work done. On the second problem, Yan writes in "Product development in the agentic era" that processes that could never scale because every launch has its own quirks are now easy to automate using Managed Agents. She adds that every agent run feels energizing to her instead of tedious. Managed Agents was in beta when she wrote this.